A web team previews HTML files from a remote server inside Claude Desktop, and the pages' embedded scripts have started to run. Their administrator prefers the earlier previews, where scripts stayed off.

In third-party (3P) deployments, Claude Desktop v4.23118.0 (2026-11-05) changed HTML previews in SSH and WSL sessions to run the page's inline scripts. To keep them off, he sets `disableBrowserExternalNavigation` in Claude Code's managed settings. That key has a second effect to weigh first: it also limits the Browser pane to localhost. If he is creating a new managed settings file for this, he adds one more entry to keep Desktop's policy:

```
parentSettingsBehavior: "merge"
```